**Who gets us approved to turn off Anthropic Human Review? I'm a developer and have never seen any terms to accept.**

An Organization Admin does it by accepting the terms. Enterprise Frontier Safeguards (EFS, in beta) needs Anthropic Human Review off, and turning it off needs Anthropic's approval for your organization. If the terms aren't offered to your admin, ask your Anthropic account team.

Approval is one of two conditions. Your organization's policy also must not require Anthropic Human Review, and an admin has to change it if it does. Should both be in order and the workspace save still gave a Human Review error, reload the Claude Console page and save again. Contact the account team if the error returns.